`add-ai-protection`, `add-guard-protection` and `add-request-protection` are three skills that appear in the Arcjet plugin's Claude marketplace listing but are marked as deprecated. Each of their descriptions opens with the same notice: "Deprecated: use the `arcjet` skill instead." The `arcjet` skill, also part of the plugin, is therefore the named replacement for all three.